**How does a pipeline get admin rights for Anthropic organization resources in Terraform? Can I create the rule in Terraform too?**

The pipeline needs a federation rule with the `org:admin` scope, and only the Claude Console can create that rule, so make it there. The rule must target a service account whose `organization_role` is `admin`.

In pipelines, the Anthropic Terraform provider (`anthropics/anthropic`, in beta) should authenticate to the Claude API through a Workload Identity Federation profile, selected with `ANTHROPIC_PROFILE` or named by `profile` in the provider block. The `org:admin` scope matters for organization resources: a federation profile without it can't see service account or federation resources, and a plan, apply or destroy that reaches them stops with an error.